**Our production patches go through two weeks of change approval. That caution makes us safer, doesn't it?**

Not according to Anthropic's Zero Trust for AI agents guide, which calls a two-week change-approval cycle for production patches a security risk in itself. It says the same of emergency containment actions, such as taking a service offline, rotating a credential or blocking a network path. The guide advises settling three things in advance: who can authorize these actions, how fast they can be authorized, and what evidence is required. Teams should also practice the authorization path so that nobody has to improvise it during an incident.